**Q: A string beginning `sk-ant-oat01-` turned up while I was debugging our Azure service, and nobody on the team remembers creating it. Where does it come from?**

That prefix marks an Anthropic access token, and in a service that uses Workload Identity Federation it comes from the runtime token exchange. The sequence for an Azure workload is:

1. Obtain a token issued by Microsoft Entra ID for the workload's identity.
2. Send that Entra token to Anthropic at `POST /v1/oauth/token`.
3. Receive a short-lived access token of the form `sk-ant-oat01-...`.
4. Call the Claude API with that access token.

So the Entra token is the input to the exchange, and the `sk-ant-oat01-...` token is the output that authenticates your calls to Claude.